**Custom connectors and the limits on scanned skills**

A custom connector is one way to test the skills that an MCP server serves to Claude. With a custom connector, Claude skips the limits on scanned skills, which are the rules on fetch time, file types and paths for skills that Anthropic scans. The exception is an Enterprise organization that has security scanning turned on. A developer who tests through a custom connector outside that case has to check those limits without help from Claude.